**Starting a leave entry in the employment-legal plugin**

To put a new employee leave into the leave register of the employment-legal plugin, from Anthropic's claude-for-legal repository, a user has two ways to begin. One is to type the command with nothing after it. The other is to add a description naming the employee or role, the type of leave, the jurisdiction and the start date, matching the skill's argument hint:

```
argument-hint: "[describe the leave — employee/role, type, jurisdiction, start date]"
```

Either way, the command to type is `/employment-legal:log-leave`, which runs the log-leave skill.